**Measuring how long a tool ran (Python Agent SDK)**

Tool execution time is available to Python Agent SDK hook callbacks after a success (the `PostToolUse` event) and after a failure (the `PostToolUseFailure` event). The value is an integer count of milliseconds, and it may be absent. `PostToolUseHookInput` and `PostToolUseFailureHookInput` both expose it under the optional key `duration_ms`, so one helper can serve the two events.

```python
def log_timing(hook_input):
    ms = hook_input.get("duration_ms")
    if ms is not None:
        print(hook_input["tool_name"], ms)
```